**Startup program credits and plan credits when an app bills you**

A startup holding credits from Anthropic's startup program can't spend them on Claude API requests that another company's app bills to its organization. The same goes for credits from the partner and VC programs. Monthly API credits bundled with a Claude Max, Ultra, or Team plan also can't pay, as they are among the promotional credits that are excluded. These restrictions come with Linked billing, the beta Claude Platform OAuth feature in which an app bills Claude usage to a linked customer's organization.